All the eval tasks passed after Rahul turned an electronics shop's diagnostics subagent into a tool, and he is ready to move on. A colleague asks whether the specialist's warnings actually reached the customers.

Step 4 of the skill in Anthropic's single-agent-loop-kit repository says to open the trace of every task that calls the tool, even if it passed, and to read what went in and what came out. Going in: did the call carry every fact the subagent needed? Coming out: did the conclusion, with its caveats, reach the customer's reply unchanged? Rahul counts the caveats in the result and then counts them in the reply.

Those are the two handoffs this change adds, and a wording check can pass while one of them drops something.